**Conditions for a directory plugin that runs third-party packages**

Running an npm or PyPI package from a Claude plugin directory plugin comes with pinning requirements. npm packages take an exact version, as in `npx -y <package>@1.2.3`, and Python goes through `uv run` with `--frozen` or `--locked` against a committed `uv.lock`. In hooks, skills, and scripts a lockfile is also mandatory. Validation continues to block problems such as Git conflict marks in `package-lock.json` or a `node_modules` folder next to it. All of this applies when the organization has Verified status.